**Q: Why does Claude Desktop on 3P tell me "This connector is provided by a plugin, and you can't sign in to it here."? A coworker's copy says "cannot" instead. Different errors?**

They're the same message. Versions before Claude Desktop 19.28495.1 word it with "cannot". In Claude Desktop on 3P (third-party), it means that the plugin's remote MCP server entry in `.mcp.json` uses a placeholder or `headersHelper`. Signing in outside **Code** requires an entry with no `headersHelper` and no `${…}` placeholder in `url` or `headers`. If Claude can't use the server, the administrator should replace it with a managed MCP server: a `managedMcpServers` entry that has a `transport`, the plugin server's `url`, and either `oauth` or `headersHelper`.